**Questions and answers: Carta Healthcare, Amazon Bedrock and Anthropic's models**

**How does Carta Healthcare access Claude?**
Through Amazon Bedrock. Carta Healthcare extracts answers for clinical registries from hospital records, a task called clinical data abstraction, and Anthropic's case study on the company lists AWS as the partner.

**Why did Amazon Bedrock matter when the company chose a model?**
Security was the deciding factor. Carta Healthcare handles sensitive medical information, including protected health information. According to the case study, Claude's availability in Amazon Bedrock gave the company confidence through data privacy protections and assurance that customer data wouldn't be used for model training.

**What did the company say this setup made possible?**
Andrew Crowder, VP of Engineering at Carta Healthcare, credited it with both speed and security when adopting new models. In his words: "Carta Healthcare's implementation of Anthropic models via Amazon Bedrock has allowed for rapid and secure deployment of the newest models."

**Which models did Carta Healthcare use?**
It built a two-phase extraction pipeline. In the first phase, Claude Haiku 3.5 and Sonnet 4 extracted relevant information from structured data and unstructured clinical notes. The second phase synthesized that evidence into suggested answers for abstractors to validate.

**Did the company expect its use of Claude to grow?**
Crowder said so in the case study. He described Carta Healthcare as excited to use Anthropic's models more, and said it looked forward to a broader technical relationship while it explored new possibilities with Claude.